**Changing a mod that Claude wrote**

To alter a Claude-written mod in Claude Code (v2.1.287 or later), describe the change to Claude, for instance an adjustment to a mod that shows the git branch above the prompt. A mod is an event-handling plugin. Should the change fail to load, look in the transcript for a line saying so, which opens with the mod's name. Copy that line into your next message along with a request to fix the problem, since pasting it is how Claude gets to see it.